On a Claude Tag Bundle's plugins, `503` means that Anthropic couldn't read the list or complete a check, and the Claude Tag API (beta, Claude Enterprise organizations only) might have stored the change. Read the list again, and if the change is still needed, retry a limited number of times with exponential backoff. When the failed request added many plugins, split it up. Every request replaces the list, so each one must hold the current list plus a few more plugins.